**Q: Before retiring some old plugins, I'd like to know how often members run them. Surely the Claude Enterprise Plugins API has a usage count somewhere? I also can't find the Anthropic-made plugins in my list.**

Usage figures are not part of the Plugins API. It handles inventory and management, while reporting on which plugins and skills members use, and how often, comes from the Analytics APIs. Query those to decide what to retire.

The missing entries are expected too. The Plugins API does not inventory plugins that Anthropic publishes, so `GET /v1/organizations/plugins` will not return them. Their usage is still visible, because the Analytics APIs report it.